An Agent Skill on the Claude API cannot make external API calls or access the internet, because Skills have no network access on that surface. An Agent Skill is a bundle of instructions and optional resources, including scripts, that Claude uses when relevant. Consider one whose script looks up exchange rates from a web service: that lookup is impossible on the Claude API. Run in Claude Code, the same Skill would have full network access.